**Why a Claude response may hold more than one piece of content**

Code that has only handled plain chat with Claude, for example on Google Cloud's Vertex AI, is used to finding one text block in each response. Once a request offers tools (callable functions described by JSON schemas), that assumption no longer holds. If Claude chooses to use a tool, the assistant message can contain text together with information about the tool call, placed in several blocks of its `content` list. A reply with this shape is called a multi-block message.